# Worked example: routing the Claude apps gateway to Claude Platform on AWS

A platform engineer wants the Claude apps gateway to send inference to Claude Platform on AWS, the service that runs the first-party Anthropic API on AWS infrastructure at `aws-external-anthropic.<region>.api.aws`. She first confirms that the gateway runs Claude Code v2.1.198 or later, because older releases reject the `anthropicAws` provider at boot. Then she writes the upstream in `gateway.yaml`:

```yaml
upstreams:
  - provider: anthropicAws
    region: us-east-1
    workspace_id: wrkspc_...
    auth:
      api_key: ${ANTHROPIC_AWS_API_KEY}   # sent as x-api-key
```

Two fields are mandatory. `region` may contain lowercase letters, digits and hyphens, and the gateway builds the endpoint from it using the pattern `https://aws-external-anthropic.<region>.api.aws`. For her configuration that gives `https://aws-external-anthropic.us-east-1.api.aws`, so she leaves out `base_url`, the optional field that overrides the derived address. `workspace_id` travels as a header on every request, because the platform requires it. The API key stays out of the file: `${ANTHROPIC_AWS_API_KEY}` references an environment variable that the gateway resolves at boot.

None of the Bedrock-specific translation applies to this upstream. Claude Platform on AWS uses first-party model IDs, honors `anthropic-beta` headers as they were sent, and serves `count_tokens`.

The first-party IDs also save her some configuration. Since the platform resolves them, most built-in models route to the upstream without a top-level `models:` block, and she starts without one.

Later the team asks for Opus 5.6 and Sonnet 5.6. Offering either model does require the `models:` block, so she adds it, with an entry for each. Inside every entry's `upstream_model` map, she sets the `anthropicAws` key to the model's first-party ID.